Cutting at the end of an earlier request is one way to split history in keep-tail compaction (beta, Claude Messages API). The compaction request receives exactly the `messages` of that earlier request, and whatever the history gained afterward becomes the verbatim tail placed behind the summary block. On models with preserved thinking, this cut meets the cut-position condition for kept thinking, though the other conditions also apply. In Python, with `sent` holding the earlier request's messages:

```python
older, recent = sent, history[len(sent):]
summary = client.beta.messages.create(
    model="claude-opus-5-6",
    max_tokens=16000,
    system=SYSTEM,
    betas=["compact-2026-09-04"],
    messages=older,
    compaction={"type": "summarize"},
)
```